**The Claude Docs formatting toolbar: keyboard use**

The formatting toolbar in Claude Docs is reached by selecting text and then pressing Cmd+F6 on a Mac or Ctrl+F6 on Windows. Inside it, the Left arrow and Right arrow keys move between buttons, and Home and End go to the first and last. Return (Enter on Windows) or Space uses the button in focus, and the Down arrow opens a button's drop-down. Either Escape or Tab goes back to the text.